The `description` field of a Claude Code plugin agent defines when Claude should trigger that agent, and the plugin-dev agent-development skill gives validation rules for it. Its length must fall between 10 and 5,000 characters, and it must include triggering conditions and examples. Inside those limits the skill names a narrower target as best: 200-1,000 characters with 2-4 examples.